**Q: Claude Agent SDK, multi-select question, user ticks two boxes. Array or string in `answers`?**

Either one works. A clarifying question sent through the `AskUserQuestion` tool allows several selections when its `multiSelect` field is `true`. In the `answers` object that your `canUseTool` callback returns, the value for that question can be an array of the chosen labels, or those labels joined with `", "`.

As an array:

```json
{ "Which sections should I include?": ["Introduction", "Conclusion"] }
```

As a joined string:

```json
{ "Which sections should I include?": "Introduction, Conclusion" }
```

In both forms the key is the question's `question` text. Return the original `questions` array alongside `answers`, since it is required for tool processing.